**Questions and answers about Meridian Connector for QuickBooks**

*What kinds of transactions can Claude create with it?*
Meridian Connector for QuickBooks, a Claude marketplace plugin for QuickBooks Online, lets Claude create arbitrary QuickBooks transactions. Its listing singles out journal entries as one included type.

*Does it handle many records at a time?*
The listing gives two examples of higher-volume work: creating invoices in bulk and importing credit card transactions.

*Can documents be stored with the transactions?*
Yes. Receipts and supporting files can be uploaded through the connector and attached to QuickBooks transactions, so a receipt can be kept on the transaction that it supports.

*What if an accounting firm reports in its own format?*
Among the uses that the listing names is automatically filling in a firm-specific reporting template, meaning a template particular to the user's own firm.

*What is the most unusual thing someone has reported doing with it?*
The author of the listing described the craziest use case they tried as "Clone the contents of QBO A into QBO B". QBO stands for QuickBooks Online, and A and B are placeholders for the origin and the destination of the copy. The author's verdict was brief: "and… it worked". This is the author's report of their own attempt with Meridian Connector for QuickBooks.